**Our collector only takes cumulative metrics. I figured the Claude apps gateway would convert whatever Claude Code sends. Doesn't it?**

It doesn't. Claude Code sends delta metrics by default, and the Claude apps gateway relays them to your destinations without converting them. A collector that accepts only cumulative metrics needs Claude Code itself to send them that way.

Set `OTEL_EXPORTER_OTLP_METRICS_TEMPORALITY_PREFERENCE` to `cumulative` in an `env` block that the sessions read:

```yaml
env:
  OTEL_EXPORTER_OTLP_METRICS_TEMPORALITY_PREFERENCE: cumulative
```

The right place depends on the kind of session. Terminal sessions read it from the `env` block under a gateway policy's `cli` or `code` key, while Cowork sessions running on the user's machine read it from that machine's client-side managed settings. In machine settings, also set `parentSettingsBehavior: "merge"` in the highest-priority source.